**A three-hour course on bringing AI into scientific work**

A researcher who wants structured training in approaching their work in an AI-fluent way can cover the ground in roughly 3 hours, spread over 40 lessons. Anyone hoping for a credential should know in advance that no completion badge is awarded at the end. The program that fits this description is offered by Claude Academy under the name AI Fluency for Scientists, and it is in beta.